**How does claude-for-legal's launch-watcher agent know where our tracker is and what our company considers risky?**

Its first step is to read the Product Counsel Plugin's configuration file:

```
~/.claude/plugins/config/claude-for-legal/product-legal/CLAUDE.md
```

From that file it takes three things: the location of the launch tracker, the risk calibration table, and the escalation channel. The calibration table is built during the plugin's cold-start interview, which reads ten of your past launch reviews to learn what you block and what you wave through. With the configuration loaded, the agent queries the tracker for tickets whose target date is 30 days out or less.